Consider a Go service that attaches one Google Cloud Storage bucket to a workspace through the Claude Platform Admin API, as part of Enterprise Frontier Safeguards (beta). Its attach call is a workspace request that sets `inference_data_privacy`, and the Go SDK adds no beta header to such a request. The Python, TypeScript, C#, Java, PHP, Ruby and Rust SDKs behave the same way, for detaching as well as attaching. In each language, your code hands the SDK the value `efs-2026-10-01`.